**Writing a tiny shell wrapper, no SDK. Minimum header set for calling Claude? And can I drop any of them?**

A direct HTTP request that calls Claude at `https://api.anthropic.com` carries three headers:

```
Authorization: Bearer <token>
anthropic-version: 2026-10-21
content-type: application/json
```

The `anthropic-version` value names an API version, and `2026-10-21` is one example. The `<token>` is either an access token or a Developer API key.

Only one of the three can ever be left out. `Authorization` may be omitted when `x-api-key` is set instead, and `x-api-key` takes only a Developer API key. Both `anthropic-version` and `content-type` are always required. If your Developer API key is scoped to the organization, add `anthropic-workspace-id` as well.